Cue — Beyond Slides is a plugin in the Claude marketplace, listed at claude.com/marketplace/plugins/cue-beyond-slides. According to its listing, the plugin takes notes as its starting material and turns them into three kinds of output: animated presentations, pitch decks and workshop slides. The listing adds that Cue — Beyond Slides also supports print-ready documents, so its output is not limited to slides.